**Decision guide: what to type in the Claude Code VS Code extension's prompt box**

The Claude Code VS Code extension can link Claude to other services through Model Context Protocol (MCP) servers, gain features from plugins, and let Claude use your Chrome browser. Each need has its own entry in the prompt box, the input area at the bottom of the chat panel.

| You want to | Type |
| :- | :- |
| Give Claude access to an external tool, database, or API through an MCP server | `/mcp` |
| Install a plugin | `/plugins` |
| Configure or uninstall a plugin, or manage marketplaces | `/plugins` |
| Have Claude do a task in the browser | `@browser` and the task |
| Check or manage the Chrome connection | `/chrome` |

**If the need is a plugin**, one dialog covers it. To install, open the plugins dialog with `/plugins`, click **Install** on the row for that plugin, and choose a scope. Configuring a plugin, removing it, and managing marketplaces all happen in that dialog as well.

**If the need involves Chrome**, decide whether you are asking about the connection or asking for work. A question about the connection itself goes to `/chrome`. Work in the browser, such as testing a web app, goes in a prompt that starts with `@browser` and states the task, once you have checked the Claude in Chrome prerequisites.

**If the need is an outside service**, type `/mcp` and click **Add server**. After you finish the form, start a new conversation, type `/mcp` again, and check that the server shows **Connected**.